**Q: I always figured requests get blocked whenever our Inference hooks endpoint is down. Can I confirm that from the Compliance API?**

Blocking is only one of two possible behaviors, and the feed shows which was configured. Query `GET /v1/compliance/activities` for the `inference_hooks_config_updated` activity, recorded when an organization's Inference hooks configuration is created or updated, and read its `fail_mode` string.

That field describes what happens when the Inference hooks endpoint, the address that receives prompts, responses and files or their details, cannot be reached. With `fail_closed`, requests are blocked, which matches what you expected. With `fail_open`, requests are allowed.

```json
{
  "type": "inference_hooks_config_updated",
  "fail_mode": "fail_open"
}
```